Before a construction scheduling app adopts anything new, its tech lead fills in a short intake form with two fields: how mature the offering is, and which terms govern it. This time the form concerns the option that would keep the app's stored Claude prompts and responses in the company's own cloud account.

That option is Enterprise Frontier Safeguards (EFS). For the maturity field, the answer is beta.

For the terms field, EFS is available under the agreement that the organization has with Anthropic. Examples of such terms are the Internal use only terms, the Commercial Terms of Service (https://www.anthropic.com/legal/commercial-terms), and the Service Specific Terms (https://www.anthropic.com/legal/service-specific-terms). These are examples, so the tech lead should look at the company's own agreement with Anthropic and record what it says alongside the beta label.